**Last step of connector sign-up with Claude: the user clicked allow. Where do I redirect, and is a 307 fine?**

Avoid 307. After the person submits the form on your permission screen, every redirect should use status 302 or 303, because a 307 passes the form's contents on to the client.

To finish Claude's request in the signing in with Claude beta, check its age first. Your authorization server should have saved it less than 30 minutes ago. If so, redirect to the `redirect_uri` from that request, and include your authorization code and the `state` that Claude sent. Past 30 minutes, Claude refuses the redirect, so don't send it. Ask the person to connect again from Claude.